Unsure how Anthropic signs its login tokens, the developer of a ferry ticket app lists every signing method he finds in the published configuration, hoping that one of them works.

Sign in with Claude, which is in beta and can change, calls for a narrower setup. Its ID token is a JSON Web Token (JWT) signed by Anthropic, and the JWT library that verifies the signature takes two inputs from the back end.

The first is the keys. Anthropic's public keys are found at the `jwks_uri` in the discovery document.

The second is the algorithm to allow, and it should be only the one that this app uses. That is ES256, unless the app was switched to RS256. The discovery document lists algorithms too, but the library should not be handed all of them. The ferry app was never switched, so its allowed list holds ES256 alone.